Thousands of mergers and acquisitions (M&A) deals are facilitated each year in one secure workspace, according to a plugin listing in the Claude marketplace. The listing puts the volume at "thousands" annually and gives no more precise count. The workspace it refers to is the Datasite virtual data room, and the claim appears on the page for the Datasite plugin, which lets Claude connect to that room.